The restricted-data stop in Claude for Manufacturing's `supplier-quote-request` skill blocks before the quote package is assembled, not just before it is sent. It applies to ITAR, EAR, export-controlled or otherwise restricted technical data. The skill explains the ordering this way: once restricted geometry is collated into a package that is one click from an email, the control has already been weakened. Its instruction to Claude is to "Stop at the point of gathering."